**I'm new to this. I installed a plugin for my project in Claude Code, then opened a worktree from the terminal. Do I need to install the plugin a second time?**

Not if the worktree's settings turn it on. A worktree is a separate working directory of the same git repository, with its own files and branch. In a Claude Code CLI session, plugins that you installed at project scope from the main checkout also load in a worktree of that same repository, on one condition: the worktree's `.claude/settings.json` file has to enable them.

If the plugin doesn't show up, open `.claude/settings.json` inside the worktree and check that the plugin is enabled there. This works the same for worktrees created with `--worktree` and with `git worktree add`.